A team lead keeps a hand-edited list of who can open her team's security scan project, and the list is always out of date. She can build an access history from the Compliance API instead. The feed at `GET /v1/compliance/activities` records a `claude_code_security_scan_project_member_updated` activity when a person's access to a Claude Code Security scan project is granted, changed or revoked. The `member_id` field is the tagged ID of the member whose access changed, and `scan_project_id` identifies the project. The `action` field takes one of four values: `"member_added"`, `"member_removed"`, `"member_role_changed"` or `"unspecified"`. One exception needs care: a member who becomes the project's owner is also logged as `"member_removed"` while keeping access as the owner.

```
GET /v1/compliance/activities?activity_types[]=claude_code_security_scan_project_member_updated
```